**How do I attach stuff in the Claude phone app? Is it different on iPhone and Android?**

The steps are nearly identical. In Claude for iOS, tap "+" and then choose "Camera," "Photos," or "Files." Some versions of the iOS app label that last option "Add files" instead, so look for that wording if "Files" doesn't appear. In Claude for Android, tap "+" and pick from the same three choices: "Camera," "Photos," or "Files." On either platform the upload starts from the "+" button, and the only difference is that alternate label in some iOS versions.